Organization-level domain restrictions, configured in the Claude Console, cannot be widened by a single Claude API request. The `allowed_domains` list on a request's web tool must be a subset of the organization's allowed list, and any entry outside it triggers a validation error. If the request's allowed list includes a domain that the organization blocks, the API responds with a `400` error that names the conflicting entries.